**List Project Tag Values and Add Project Tag Value (Claude beta API)**

List Project Tag Values returns the values on a project tag key's list, ordered by their lower-case form. Add Project Tag Value puts a value on that list. Both belong to the Claude beta API and share one path:

```
GET  /v1/organizations/apps/project_tag_keys/{project_tag_key_id}/values
POST /v1/organizations/apps/project_tag_keys/{project_tag_key_id}/values
```

Adding a value that the list already holds returns that value unchanged. If the existing value is archived, it remains archived, so the caller should inspect `archived_at` in the response.